Being able to look up a plugin version does not mean its files can be inspected. While a Claude Enterprise organization's customer-managed encryption key is unavailable, `GET /v1/organizations/plugins/{plugin_id}/versions/{version}` normally answers, with `null` in `display_name`, `description`, `manifest_version`, `release_notes`, and `components`. The files are encrypted with that key, so the request for them fails with `400` (`cmek_key_network_blocked` or `cmek_key_disabled`). Either call may also get a `503`. The failing request is the Plugins API archive download, whose path ends in `/content`.